# Session walkthrough: a long refactor in Claude Code

A developer on a Claude Enterprise plan spends a day restructuring a service. Three events along the way each involve a different part of Claude Code's model configuration.

**Morning: choosing the model.** She wants the `opusplan` hybrid, which uses `opus` in plan mode and `sonnet` in execution, and she expects a long conversation. Her `opus` and `sonnet` aliases resolve to versions without the 1M context window by default, so she requests it:

```
/model opusplan[1m]
```

She notes the limit of that choice. Even with `[1m]`, plan mode is handled by Sonnet after the conversation exceeds 200K tokens.

**Midday: an effort limit.** Trying to raise the effort level, she sees `Your organization limits effort for <model>`. She needs the higher level, so she asks an organization admin to lift the limit. After the admin makes the change, she restarts Claude Code.

**Afternoon: an overloaded model.** Her settings contain a fallback chain, the ordered list of models Claude Code tries when the primary model fails. One request hits an overload, and Claude Code works through the entries in order until a model accepts it. That model serves the current turn only. When she sends her next message, Claude Code tries the primary model first.

She considers extending the chain to five models and drops the idea. After duplicates are removed, Claude Code keeps at most three models and ignores any further entries.